**Worked Example: Planning an Order-Status Chatbot Pilot**

Suppose a hypothetical retailer is choosing its first AI project and follows Anthropic's Enterprise AI Transformation Guide for Retail.

**Finding the problem.** The team starts with interviews, because the guide holds that the most successful AI transformations begin with deep listening rather than technology evangelism. Leading with staff frustrations, it says, builds trust and ensures the strategy addresses real needs. The interviews surface two complaints that match the guide's own examples. Category managers are kept from strategic assortment planning by manual spreadsheet work, and customer service representatives face repetitive order status inquiries. The guide expects each group to turn into supporters once AI takes on that work. The retailer picks a chatbot for order status, so that representatives can focus on complex customer issues.

**Recruiting champions.** The guide advises finding change champions at every organizational level. The team enlists a respected manager who influences her peers, a technical expert who understands both the legacy systems and AI capabilities, an enthusiastic early adopter, and a skeptic whose questions reveal legitimate implementation concerns. Each receives extra training, direct access to leadership, and recognition that makes the advocacy visible.

**Testing accessibility during the pilot.** Chatbots are among the interfaces the guide names for ADA/WCAG compliance, alongside product recommendation interfaces and voice assistants. All must work with screen readers, support keyboard navigation and meet accessibility standards. The team schedules this testing inside the pilot phase, since the guide says it should not be left as an afterthought.

**Setting the clock.** The retailer aims to show a result within 30-60 days. Demonstrating quick wins in that window, rather than asking staff for multi-year faith, is one of the guide's ways of addressing skepticism.